**The webhook flow in the MCP Events extension**

The webhook flow in SEP-3415, the Model Context Protocol Events extension (created 2026-10-05, Final), has four stages:

1. The client calls `events/subscribe` with its callback URL and secret.
2. As events occur, the server POSTs `{eventId, name, timestamp, data, cursor}` with a Standard Webhooks signature, and the endpoint answers 200 OK.
3. Before each `refreshBefore` expiry time, the client calls `events/subscribe` again.
4. To finish, the client sends `events/unsubscribe {name, arguments, delivery: {url}}`, or stops refreshing and lets the TTL (time to live) expire.